**Q: First time tearing down my Anthropic Terraform setup, and `terraform destroy` errored out rather than removing a resource. I never turned on any safeguard. What could be blocking it?**

Deletion protection is one likely cause. Some resources in the Anthropic Terraform provider have it, and it is on by default, so it applies without you enabling anything. As long as it stays on, `terraform destroy` stops with an error and doesn't carry out the delete or archive that it would otherwise perform for that resource type.

Only some resource types carry this protection. Each resource's arguments and attributes are described on its reference page for the `anthropics/anthropic` provider on the Terraform Registry.